# Worked example: replacing an agent that has a scheduled deployment

A team runs a weekly report with Claude Managed Agents and manages it through the Anthropic Terraform provider on the Claude API. Its provider block checks the organization and the workspace:

```hcl
provider "anthropic" {
  organization_id = "00000000-0000-0000-0000-000000000000"
  workspace_id    = "wrkspc_00000000000000000000000"
}
```

**The setup.** The configuration holds all eight Managed Agents types: `anthropic_beta_agent`, `anthropic_beta_environment`, `anthropic_beta_vault`, `anthropic_beta_vault_credential`, `anthropic_skill`, `anthropic_beta_memory_store`, `anthropic_beta_memory`, and `anthropic_beta_deployment`. They live in the workspace that the provider acts in. The team created them once, and they have persisted across every session since.

**The goal.** The team wants to retire the current agent in favor of a new one and keep the weekly schedule running.

**The order of work.** Destroying an `anthropic_beta_agent` archives it permanently and archives its deployments too. Destroying the `anthropic_beta_deployment` directly also archives it for good, which ends the schedule. The team therefore works in this sequence:

1. Create the new agent.
2. Move the deployment to the new agent.
3. Destroy the old agent.

With the last two steps reversed, the deployment would be archived along with the old agent. Some resources also have deletion protection, on by default, which makes `terraform destroy` stop with an error while it is on.

**Beta headers.** Seven of the eight types have `beta_` in their names, and each of those calls a beta API. The team writes nothing for the headers that every call to such an API needs, because the provider sends them. Suppose the new agent uses one argument that needs a further beta header. That header goes in the type's `betas` argument, provided the type has one.